# Questions and answers about Claude Sonnet 4.5 and Claude Haiku 4.5

**What can these two models do that other Claude models cannot?**
They have context awareness, and no other Claude model does. A context-aware model keeps track of how much of its context window is left as the conversation proceeds. It treats that remainder as a "token budget" and manages its tasks to fit.

**Which tool complements context awareness?**
The memory tool is a good partner for it when an agent has to pass from one context window to the next.

**Is Claude Sonnet 4.5 still available?**
On Anthropic-operated platforms it is retired. Partner-operated platforms decide their own retirement schedules, so a team that reaches the model through a partner needs to check that partner's timeline.

**Can these models use adaptive thinking?**
No. Adaptive thinking (`thinking: {type: "adaptive"}`), in which Claude determines when and how much to think, is not supported on Claude 4.5 and earlier models. Extended thinking is the only kind they offer. With it, the developer sets the budget in the Claude API request:

```text
thinking: {type: "enabled", budget_tokens: N}
```

**What should a team on Claude Haiku 4.5 do about thinking?**
It should keep extended thinking for as long as it stays on that model. Getting adaptive thinking requires migrating to a more recent model. The team should also note that a more recent model will not have context awareness, since that feature is limited to these two models.